**Q: Just installed Claude Code. How do I sign in, and how will I know it worked?**

Run this in your terminal:

```bash
claude
```

On first launch, Claude Code opens a browser window where you log in. Once the login completes, the terminal displays `Login successful` and asks you to press `Enter` to continue. That message is your confirmation. There are cases where Claude Code can skip the browser step, for example when you have set `ANTHROPIC_API_KEY` and approve the key, or when you already signed in with `claude auth login` before your first session. Outside cases like those, expect the browser window on the first run.